**Worked example: a request that mixes Zoom Apps with the Meeting SDK**

Suppose a developer is working with the partner-built Zoom plugin for Claude, from Anthropic's knowledge-work-plugins GitHub repository, and asks how to "show contents in Zoom App via Meeting SDK". The plugin's Zoom Apps SDK skill (`zoom-apps-sdk`) covers this wording on its concept page "Zoom Apps vs Meeting SDK (Common Confusion)". According to that page, forums show a pattern of developers applying Meeting SDK concepts inside Zoom Apps, and the reverse.

**Step 1: clarify.** For this question the skill directs Claude to find out, before anything else, which experience the developer actually wants. The two options are an experience inside Zoom and an experience embedded in the developer's own product.

**Step 2: apply the practical rule.** The answer selects the SDK.

- Suppose the developer replies that the content should appear in a sidebar app inside Zoom. The skill's rule sends that case to the Zoom Apps SDK.
- Suppose the reply is instead that the Zoom meeting UI should be embedded inside the developer's product. The rule sends that case to the Meeting SDK.

**Step 3: follow the chosen path.** In this example the developer wants the sidebar, so the project is a Zoom App built with the Zoom Apps SDK. The skill states that an app of this kind runs in Zoom's embedded browser and uses `@zoom/appssdk` capabilities to interact with the meeting. The original request named the Meeting SDK, but the clarified goal leads to the Zoom Apps SDK.